An owner can judge which tasks are easy, but only the brief can show which are big, so Anthropic's Small Business plugin orders its weekly growth recommendations by impact. There are exactly three, and each gives the step to take, a supporting number from the brief, and a rough value. In a week needing no change, Claude is told to say so, since manufactured actions teach the owner to disregard every recommendation. These rules belong to the `marketing-monday` skill.